# Three seam defects compared by how they surface

A seam, in the chain-seams guide of Anthropic's Small Business plugin, is the join between two steps of a command. The guide describes three defects at these joins, ordered by when they bite, and each one reaches the owner differently.

| Defect | How it shows itself | What it costs |
|---|---|---|
| One number passed between skills that measure different universes | A flattering ratio | A budget decided on a fictional figure |
| A recurring cadence nobody set | Nothing arrives | The owner concludes the plugin is broken |
| Times wrong by hours | A wrong hour in a brief, invite or reminder | Embarrassment, or a lost candidate |

The mismatched number leaves a visible clue. When a ratio comes out an order of magnitude better than the industry has any right to be, the guide says to inspect its inputs before reporting it.

The unset cadence fails silently and slowly. An owner who is told "saved" believes the report is handled and stops producing it by hand; the absence is first taken for a missed message and later for a broken plugin. The guide calls it "a broken promise with a two-week fuse" and forbids telling an owner that a schedule is set unless something was really scheduled.

The time error varies in severity with the direction of the action. Inside a summary that only the owner reads, a wrong hour is embarrassing. Once it goes outward, as when `hiring-screener` sends interview invitations or `lead-triage` blocks call time, the guide regards it as unrecoverable: a candidate given the wrong interview hour is lost, and no apology repairs that.